`inferenceFoundryResource` is a string configuration key in Claude Desktop on 3P, available since version 1.2581.0 and shown as **Azure AI Foundry resource name**. It holds the name of the Microsoft Foundry resource, and the app builds the endpoint URL from it as `<resource-name>.services.ai.azure.com`. Setting a gateway address in `inferenceFoundryBaseUrl` does not make the key optional. In that setup it remains required and should name the Foundry resource behind the gateway.